# Questions about defaults and edge cases in build-dashboard controls

This briefing covers the dropdown, date range and table controls of the `build-dashboard` skill, which generates self-contained HTML dashboards as part of the data plugin in Anthropic's `anthropics/knowledge-work-plugins` repository.

**What does a dropdown contain?** The `<select>` sits in a `filter-group` div, begins with an `<option value="all">` entry and has `onchange="dashboard.applyFilters()"`. Calling `populateFilter(selectId, data, field)` retains that "All" entry and adds the field's unique values after it, one option each. Duplicates are removed and the values sorted by `[...new Set(data.map(d => d[field]))].sort()`.

**What if only one date is filled in?** The range consists of two `<input type="date">` fields, `filter-date-start` and `filter-date-end`, and both trigger `dashboard.applyFilters()` on change. The range helper tests a bound only when it has a value, so an empty bound is ignored:

```javascript
function filterByDateRange(data, dateField, startDate, endDate) {
    return data.filter(row => {
        const rowDate = new Date(row[dateField]);
        if (startDate && rowDate < new Date(startDate)) return false;
        if (endDate && rowDate > new Date(endDate)) return false;
        return true;
    });
}
```

**Are boundary values included?** Yes. After conversion with `new Date()`, only rows earlier than the start date or later than the end date are dropped, and a row whose value equals a boundary is kept.

**In what order does the table first appear?** It appears unsorted. The variable `sortCol`, which records the sorted column, starts as `null`, and the first render shows the rows as supplied.

**Does sorting alter the underlying rows?** No. The `sortTable` function calls `[...data].sort(...)` on a copy, and the original order is preserved. Its comparison relies on `<` and `>`, with the result negated when the direction is descending.